**`sandbox.enabled` (Claude Code managed setting)**

`sandbox.enabled` forces sandbox mode in Claude Code when an administrator sets it to `true` in managed settings. Managed settings sit at the top of Claude Code's settings hierarchy, so a developer's user or project settings cannot override the value. On Claude Enterprise it can be delivered as a server-managed setting, defined by an Owner or Primary Owner in the admin console, or as an endpoint-managed setting that IT deploys to devices.

```json
{
  "sandbox": {
    "enabled": true
  }
}
```